**Agent starts writing its farewell with work still undone**

*Fun one: my Claude agent can save notes to disk, and my loop reloads them in a new window. Late in a long run it still starts finishing up. Why doesn't it just use the notes?*

Probably because nothing told it that the handoff exists. Current Claude models (Claude 4.6 and later, plus Claude Haiku 4.5) might sometimes try to close out their work as the context limit approaches. When your agent harness, the code that runs Claude in a loop, compacts context or lets Claude save context to external files, as Claude Code does, put that information in the prompt so Claude can act on it. The memory tool also pairs well with context awareness, found only in Claude Haiku 4.5 and Claude Sonnet 4.5, for managing those transitions.